A team's online course platform already shows references for lesson material that it sends to Claude as custom content documents with the Citations feature. Now the team is adding retrieval over a library of articles and wonders whether it must rethink how text is chunked.

The `search_result` content block in the Claude Messages API fits the retrieved articles, since it carries your content along with a `source` and `title` that appear in each citation. Its citation model is the same one that custom content documents use in the Citations feature: a citation covers a range of text blocks.

For search results, the team puts chunks in the `content` array and sets `citations.enabled` to `true`. Citations arrive with the type `search_result_location`, where `start_block_index` and `end_block_index` mark the covered blocks. Smaller blocks produce finer citations, and one large block is returned in full whenever it is cited.